**Cancel sign-in**, **Sign in**, and **Yes, trust this gateway** are the controls for the identity check during Claude apps gateway sign-in in the Claude Code VS Code extension (Claude Code v2.1.316 or later, with the gateway URL set on your computer). You are shown the gateway URL and possibly a certificate fingerprint, and you compare them with what your administrator published. **Sign in** accepts the URL, and **Yes, trust this gateway** accepts the fingerprint. If either value differs from the published one, click **Cancel sign-in** and tell your administrator.